**How to start with the Claude Agent SDK for TypeScript**

These steps follow the README and LICENSE.md files of Anthropic's GitHub repository anthropics/claude-agent-sdk-typescript. The Claude Agent SDK lets a program build AI agents that have Claude Code's capabilities, such as editing files and running commands.

1. **Read the terms of use.** Use of the SDK is subject to Anthropic's Commercial Terms of Service, found at https://www.anthropic.com/legal/commercial-terms. That condition comes from LICENSE.md, which also marks the SDK as copyright Anthropic PBC, with all rights reserved.

2. **Check your Node.js version.** A badge at the top of the README shows Node.js 18+.

3. **Install the package from npm.**

```sh
npm install @anthropic-ai/claude-agent-sdk
```

4. **Open the official documentation.** The README links an overview at https://docs.claude.com/en/api/agent-sdk/overview for learning more about the SDK.

5. **Report bugs and request features on GitHub.** Anthropic welcomes feedback and asks for both kinds of report as issues, filed at https://github.com/anthropics/claude-agent-sdk-typescript/issues.

6. **Find other developers.** The Claude Developers Discord, at https://anthropic.com/discord, is where people building with the Claude Agent SDK can get help, share feedback and discuss their projects with the community.

The two files answer different questions. Installation, documentation and support channels are in the README, while the statement of Anthropic PBC's copyright and the link to the Commercial Terms of Service are in LICENSE.md.